**Worked example: reading tool names at `tool.list` in Claude Code's sec-default mod**

Suppose an organization delivers a managed MCP server named `corp`. Claude Code's built-in sec-default mod protects its tools at `tool.list`, the event whose answer is the tool pool for the model and all agents, so that a plugin a person installed (a `user`-tier plugin) cannot remove or reword them. The same protection covers plugins the organization seats and the servers their manifests declare.

*Which tools are the organization's?* A managed server's tools are recognized by the whole name as the engine spells it, `mcp__<server>__`, and never by a fold. A fold is a loose comparison in lower case with every run of `-` and `_` treated as one `_`. Another server whose name merely begins like `corp` is therefore not mistaken for it. Seated plugins are different: a plugin and its own servers, under `mcp__plugin_<plugin>_`, are compared fold to fold. Policy may list the id in another letter case, and a second plugin whose name starts with the seated one's plus `-` or `_` reads the same.

*Which additions are dropped?* A tool added by a `user`-tier hook is dropped while managed settings hold `allowedMcpServers`, or when its whole name, fold to fold, reads as a tool of a delivered server or plugin. Being vouched for through an `enabledPlugins` id earns no exception, because the answer does not record which hook added an entry.

*Joined words.* An added tool called `McpCorpExport` has no `mcp__`, yet reads as a `corp` tool with its words joined, so it is dropped. So is a name differing only in case or word joining from one the organization's tiers list. An `mcp__` name is never read this way: by that comparison, `mcp__corp_tools__x` is not a tool of `corp`.